Priya is writing setup notes for a lab of disposable Linux and Windows VMs where Claude Code wipes and recreates projects, and she wants one recipe per shell so deletions of critical paths, such as the working directory, stop pausing for approval. In Claude Code v2.1.311 or later, she sets one variable in the shell, then starts `bypassPermissions` mode from it.

macOS, Linux and WSL:

```bash
export CLAUDE_CODE_EVEN_MORE_DANGEROUSLY_SKIP_PERMISSIONS=1
claude --permission-mode bypassPermissions
```

Windows PowerShell:

```powershell
$env:CLAUDE_CODE_EVEN_MORE_DANGEROUSLY_SKIP_PERMISSIONS = "1"
claude --permission-mode bypassPermissions
```

Windows CMD:

```batch
set CLAUDE_CODE_EVEN_MORE_DANGEROUSLY_SKIP_PERMISSIONS=1
claude --permission-mode bypassPermissions
```

Her notes need a warning as well. This removes a safety prompt for destructive deletes, so `rm -rf ~` can run without asking, and it belongs only in an isolated environment whose contents can be lost.